**What command and user should a systemd service for a Claude Code self-hosted runner use? Does it need root?**

The runner runs as `claude`, a non-root user. In the example for Debian or Ubuntu on x86-64 with the self-hosted Agent Proxy (public beta), root saves the unit as `/etc/systemd/system/claude-runner.service`. These are the lines for ordering, user and command; the full unit also has pre-start checks, environment variables and hardening:

```ini
[Unit]
Requires=claude-runner-egress.service
Wants=network-online.target
After=claude-runner-egress.service network-online.target

[Service]
User=claude
Group=claude
ExecStart=/usr/local/bin/claude self-hosted-runner --environment-secret-file /etc/claude/environment-secret --base-dir /workspace --capacity 1
```

The unit requires `claude-runner-egress.service`, the unit for the egress rule that limits what the runner can reach. It starts after both that unit and `network-online.target`.